Preserved thinking is the set of Claude API rules under which a thinking block, a block of Claude's earlier reasoning, can be dropped from the context. A drop can follow a switch to another model or an edit to the conversation history. The effect on prompt caching is partial. Cached tools and the cached system prompt are kept, while messages miss the cache starting at the removed block. A block that is cleared has the same caching effect as one that is dropped.